**Q: I'm measuring how long preprints take to reach a journal, medRxiv included. `search_biorxiv_publications` sounds like the tool for that in Claude's bioRxiv connector. Correct?**

Not if you need medRxiv. `search_biorxiv_publications` offers simplified tracking of bioRxiv publication outcomes only, and it excludes medRxiv. The better fit for your study is `search_published_articles`, which tracks preprints that made the transition to peer-reviewed publication. It returns both the original preprint DOI and the published journal DOI, along with publication dates, so you can analyze preprint-to-publication timelines. A prompt in this vein is "Show me recent genomics preprints that have been formally published and compare preprint vs publication dates."